Viktor commits his work every few minutes and rolls back with git, so he has no use for Claude Code keeping its own restore points for his files. He wants that tracking off for the day's session without editing any configuration.

The feature is file checkpointing, and the environment variable `CLAUDE_CODE_DISABLE_FILE_CHECKPOINTING` disables it when set to `1`:

```bash
export CLAUDE_CODE_DISABLE_FILE_CHECKPOINTING="1"
claude
```

The variable overrides the `fileCheckpointingEnabled` setting, so Viktor can leave that setting as it is. The consequence is that the `/rewind` command will not be able to restore code changes, which leaves his own commits as the way back from a bad edit. A person who finds that `/rewind` cannot bring code back can check whether this variable is set.